To learn whether a retrieval augmented generation (RAG) pipeline answered a question properly, and why, a second model can check the pipeline's Generated Answer against a reference Correct Answer. Anthropic's Claude Cookbook RAG guide of July 2, 2024 does this in its end-to-end evaluation. The reasoning comes back in `<explanation>`, the pass-or-fail result comes back in `<is_correct>` as `true` or `false`, and `<content>` tags wrap both. A failing verdict looks like this:

```xml
<content>
<explanation>The Generated Answer is incorrect. ...</explanation>
<is_correct>false</is_correct>
</content>
```

The model doing this comparison is called the judge.